# Who sets the depth of Claude's thinking: budget, platform or effort

Claude can reason before it answers, and how a developer influences that reasoning depends on the API and the model. Three arrangements are worth separating.

**The developer names a budget.** This is extended thinking, requested with `thinking.type: "enabled"` and a `budget_tokens` value. It is a legacy feature, and setting a budget is possible only on the Messages API. Each listed model carries one of two labels. Claude Mythos Preview, Claude Opus 4.5 and Claude Haiku 4.5 are marked "Available", whereas Claude Opus 4.6 and Claude Sonnet 4.6 are marked "Deprecated". Not every platform lists all five. Claude 4.7 and later models reject such requests with a 400 error.

**The platform names a budget.** Managed Agents does not offer extended thinking as something a developer configures. An agent running a Claude 4.5 model nevertheless thinks, because Managed Agents switches on manual thinking, meaning thinking against a token budget, by itself. That budget is fixed, and the developer cannot enlarge or shrink it.

**No budget is named.** For models newer than Claude 4.5, Managed Agents uses adaptive thinking, the recommended alternative to extended thinking. The model generation therefore decides the mode inside Managed Agents: manual with a fixed budget on Claude 4.5 models, adaptive on later ones.

In Managed Agents the developer's control is effort, set on the agent's model, and `budget_tokens` plays no part. Effort is also the setting for depth and cost on Messages API models that use adaptive thinking, which is the recommended choice for any model that accepts both kinds of thinking.